**Where to find the Anthropic PHP SDK**

Developers looking for Anthropic's PHP library for the Claude API have two places to go, and the identifiers differ. To browse the repository on GitHub, open https://github.com/anthropics/anthropic-sdk-php, which is the `anthropic-sdk-php` project under the `anthropics` account. To add the library to a project with Composer, use the name it is published under on Packagist, which is `anthropic-ai/sdk`.